# How to fetch every member of a large group with curl

This procedure uses List Compliance Group Members, the Claude API endpoint that returns a group's members, and it assumes two shell variables: `GROUP_ID` for the group and `ANTHROPIC_COMPLIANCE_API_KEY` for the key.

**Step 1. Make the first request.** The documented call sends the key as a bearer token in the `Authorization` header:

```bash
curl https://api.anthropic.com/v1/compliance/groups/$GROUP_ID/members \
    -H 'anthropic-version: 2026-10-21' \
    -H "Authorization: Bearer $ANTHROPIC_COMPLIANCE_API_KEY"
```

**Step 2. Choose a page size if the default does not suit you.** The optional `limit` query parameter caps how many results come back. Leaving it out gives a cap of 500, and any value from 1 to 1000 is allowed.

**Step 3. Read `has_more`.** This boolean in the response tells you whether records exist beyond the set you just received. When it is `false`, you have reached the end of the list.

**Step 4. Request the next page.** When `has_more` is `true`, copy the response's `next_page` value into a variable such as `NEXT_PAGE` and send it as the `page` query parameter:

```bash
curl -G https://api.anthropic.com/v1/compliance/groups/$GROUP_ID/members \
    --data-urlencode "limit=1000" \
    --data-urlencode "page=$NEXT_PAGE" \
    -H 'anthropic-version: 2026-10-21' \
    -H "Authorization: Bearer $ANTHROPIC_COMPLIANCE_API_KEY"
```

**Step 5. Repeat steps 3 and 4** with each new response, collecting the `data` arrays as you go.

One warning applies throughout. The token is opaque, which means its contents are not meant for the client to read. Pass it back as you received it, and do not parse or interpret it, since Anthropic may change its format without notice.